**Exercise: choose the opening event for six Claude Managed Agents jobs**

A session in Claude Managed Agents (beta) can begin with `user.message`, a plain message, or with `user.define_outcome`, which gives the agent a task and a rubric and has its work graded and revised. Pick one for each job.

1. Compile a dataset of product listings.
2. Answer customers' billing questions all day, where a wrong answer is costly.
3. Open one pull request for each incoming issue.
4. Close stale tickets in an outside tracker on a schedule.
5. Write a weekly report and email it to the team.
6. Escalate overdue tickets and also produce a summary report.

**Answers**

1. Use `user.define_outcome`. The session's job is one deliverable, as with a report, a PR or another artifact.
2. Use `user.message`. Agents that answer a stream of questions (Q&A, support, a solver) get no outcome per answer, no checker agents and no client re-check loop, and high stakes for accuracy do not change that.
3. Use `user.define_outcome` in each issue's session. The requests arrive as a stream, but every one becomes its own deliverable. A reply or a short answer would not qualify.
4. Use `user.message`. The work consists of changing records in an outside system, which covers filing, escalating and closing tickets, whether in a session or a scheduled run.
5. Use `user.define_outcome`. Emailing or posting the artifact afterward does not remove the outcome.
6. Use `user.define_outcome`. When a job both changes records and produces an artifact, the artifact decides.